Two checks come ahead of federating a Kubernetes cluster with the Claude API through Workload Identity Federation (WIF). On the Anthropic side, confirm that you may create federation issuers, federation rules and service accounts for your organization in the Claude Console. On the cluster side, confirm that the API server has an issuer configured, which most distributions do by default. Clusters built with kubeadm typically have `https://kubernetes.default.svc.cluster.local`. The API server flag that carries this setting is `--service-account-issuer`.